Maren runs people operations at a small design studio that uses Remote for its staff and freelancers. Her developer colleague works in Claude Code all day, and she asks whether questions about pay, leave and spending could be handled from there.

The Remote.com plugin, listed in the Claude marketplace on claude.com, is made for this. It gives access to Remote's HR, payroll, contractor, time-off and expense tools directly from Claude Code. The connection runs through the Remote MCP server, where MCP (Model Context Protocol) is the means by which Claude Code reaches Remote's tools. The listing is at https://claude.com/marketplace/plugins/remote-com and has an "Add to Claude" button, which her colleague can use to add the plugin.